After each merge, a build engineer named Dara runs a homemade script against her team's MCP server, pastes the results into a spreadsheet, and compares them by eye with last week's row. Slowdowns slip past whenever she is on leave.

Load testing in the MCP Inspector, the reference tool for testing and debugging MCP servers, supports CI thresholds and baselines. In general terms, a threshold is a limit that a run is checked against, and a baseline is a reference result used for comparison. Together they address what her spreadsheet was attempting, inside continuous integration.

Load can be concurrent or sustained, and it can be driven from the web client, the CLI, or the experimental `mcpdo` client. For a pipeline, the CLI client is the one designed for CI, being scriptable and machine-readable; it is selected with `npx @modelcontextprotocol/inspector --cli` and needs Node.js 22.23.4+, 24.22.1+, or 26.12.1+.